When work with an AI seems to circle without progress, the recommended response is to step back and examine your goals, checking whether they are actually the right ones to pursue. That advice is the key takeaway of the lesson "Set a clear goal for you and for the AI," which belongs to the AI Fluency for Scientists (beta) course on Claude Academy.